**Seeing when a federation rule is enabled or disabled for a workspace**

Enabling an OIDC federation rule for a workspace is logged in Anthropic's Compliance API activity feed as `platform_federation_rule_workspace_added`, and disabling it for a workspace is logged as `platform_federation_rule_workspace_removed`. These rules let tokens from a registered external identity provider, called a federation issuer, authenticate as a service account, user or OAuth app. Editing a rule produces `platform_federation_rule_updated`, while archiving it produces `platform_federation_rule_archived`.

```
GET /v1/compliance/activities?activity_types[]=platform_federation_rule_workspace_added
```